An open-source maintainer has added an attribution requirement for three files she wrote, and has described it only on her project's website. She wonders whether that is enough. Her project is under the GNU General Public License v3.0, the license reproduced for FFmpeg 7.0.2 in THIRD_PARTY_NOTICES.md of the anthropics/skills repository.

The website alone does not satisfy section 7. Anyone who adds terms to a covered work under section 7 must place, in the relevant source files, a statement of the additional terms that apply to those files, or a notice indicating where to find the applicable terms. She can therefore write the terms into each of the three files or put a pointer in each one. Additional terms, permissive or non-permissive, may be a separately written license or be stated as exceptions, and the requirement applies either way.